Message threads (beta, Messages API) store a conversation on the server for a short time, but that copy is best-effort and no API exists to read it back. When you send the `thread` field yourself rather than through the SDK thread helper, your code holds two pieces of state: a full copy of the conversation history and the `id` of the latest response. The `id` is what the next continue request names, and the history is what your code replays when the thread can't be continued.

```python
history: list[BetaMessageParam] = []  # your own copy of the whole conversation
previous_id: str | None = None
```